**`BetaLocalFilePolicy` and symlinks: two checks that behave differently**

`BetaLocalFilePolicy` (TypeScript: `BetaNodeFilePolicy`), the file policy shipped with the beta browser toolset in the Anthropic SDKs, involves two checks. The first runs on uploads: the SDK resolves the path, following symlinks, and refuses it when it lands outside the upload roots. The second concerns layout: a download directory that equals an upload root, sits within one, or contains one triggers a configuration error. That second check can overlook a symlink, so keeping links from overlapping the two directories is your responsibility.